**`endChat`, `endVideo` and `endScheduledCallback` do not release the service**

These three calls are the end actions in the Zoom Contact Center SDK:

```
endChat
endVideo
endScheduledCallback
```

According to the Zoom plugin's Contact Center runbook in Anthropic's knowledge-work-plugins repository, an end action is not the same as service release. An integration also has to apply the cleanup specific to its platform, such as `logout`/`logoff` and the release or uninitialize APIs.